**The `paused` status as a precondition for unpausing**

`paused` is the `status.type` value that an agent on a self-hosted Claude Managed Agents server should reach before you unpause it. Unpausing earlier has two risks: a worker can run an open tool call although your client sent no message, and the agent can answer an earlier message. The status doesn't close everything, because custom tool calls and calls that wait for approval can still be open at `paused`.